A litigation support paralegal at a manufacturer has been asked to tell several engineers to keep their files on a certain product line. She wants her facts ready before drafting. The notice is a discovery hold, also called a litigation hold, and in Anthropic's Legal Productivity Plugin it is requested with `/legal-response hold` or `/legal-response discovery-hold`.

The skill instructs Claude to ask her for five things at its detail-gathering step. They are the matter name and reference number; the custodians, meaning the people who need to preserve material; the scope of preservation, given as date range, data types and systems; the outside counsel contact; and the effective date. These details are what customize the template. The skill checks escalation triggers first and produces no templated response when one is detected. Its drafts are not legal advice and should be reviewed by qualified legal professionals.